The `invention-intake` skill in Anthropic's ip-legal plugin (repository anthropics/claude-for-legal) calls its own output "a first-pass screen by a non-specialist, not a patentability opinion." It instructs Claude to put that statement at the top of every output: "Do not drop it, do not soften it." The skill also names three things it leaves undone when screening an invention disclosure. It performs no prior-art search, does not assess what is in the art, and does not construct claims.